Sometimes an MCP server is told to stop a request it has no knowledge of, one it has already finished, or one that cannot be cancelled at all. In each of these situations, version 2026-07-28 of the Model Context Protocol (MCP) leaves the server free (MAY) to take no action on the cancellation notification, the message with the method `notifications/cancelled`. A client therefore has no guarantee that sending it will halt the work.